The outputs directory of a Claude Managed Agents (beta) session, `/mnt/session/outputs/`, connects the sandbox to the Files API: whatever the agent writes there becomes available as a file scoped to that session. Filtering by `scope_id` requires the `managed-agents-2026-04-01` beta header, which this Python SDK call passes explicitly:

```python
files = client.beta.files.list(
    scope_id="sesn_abc123",
    betas=["managed-agents-2026-04-01"],
)
for file in files:
    print(file.id, file.filename)
```

Output files show up shortly after writing finishes, sometimes a few seconds after the session goes idle.